**Worked example: changing the SQLite schema of the healthcare documents server**

Suppose a contributor to the anthropics/healthcare repository edits a view in the schema of the documents server, the MCP server behind the contracts skill. The contracts `verify` skill shapes the work as follows.

*Finding the database.* The contributor might look for a directory called `contracts` and find nothing, because the data directory is named after the server:

```
~/.claude/data/healthcare/documents/data.sqlite
```

This one file is shared across checkouts. It is safe to delete, which is also what the schema version check tells users to do, but tests must never be driven against it.

*Testing in isolation.* The contributor points `CLAUDE_HEALTHCARE_DATA` at a scratch directory. That directory must be the parent, since the server adds `documents/` to the path itself. When a test needs a corpus name, the contributor queries `corpus_documents.corpus` and does not guess.

*Deciding whether the change is breaking.* Views and triggers are dropped and recreated on every open, so the edited view reaches existing databases with no further work. Had the contributor dropped a column, the change would be breaking. It would require a `SCHEMA_VERSION` bump, and every user would have to delete their database.

*Final check.* For either kind of schema change, the skill says to open the real database read-only afterwards and confirm that this value did not move:

```
PRAGMA user_version
```